**After scrubbing a secret from the messages, I send `"drop_block"` to deal with the thinking. Is that sufficient?**

It isn't. `"drop_block"` leaves the thinking blocks sitting in your stored history. Any of them can repeat the text you removed, and you can neither read nor edit what is inside.

On Claude models with preserved thinking, such as Claude Mythos 5.2, once you have removed a secret, personal data, or injected text, delete every `thinking` and `redacted_thinking` block located after the first place that text showed up. When the text was in `system` or `tools`, this means deleting all of them. The Claude API conversation then continues without that reasoning.